A DevOps contractor is stuck: the deployment attaches permissions to an identity that a new account doesn't have yet, and his first attempt has already failed. The Long-Horizon Coding Agent demo (archived repository anthropics/riv2025-long-horizon-coding-agent-demo) calls this the IAM role and CDK chicken-and-egg problem, and its LEARNINGS.md solves it with a two-pass deployment.

1. Delete the orphaned ECR repository left by the failed first deploy, manually in the AWS console.
2. Deploy without the role name so that the stack can create the other resources:
   ```bash
   make deploy-infra AGENTCORE_ROLE_NAME=""
   ```
3. Create the AgentCore execution IAM role manually, with a trust policy that allows `sts:AssumeRole` for `bedrock-agentcore.amazonaws.com`.
4. Deploy again, this time with the role name, to attach the generated policies:
   ```bash
   make deploy-infra
   ```